Having inherited a recruiting-software vendor's Claude setup, a new developer is reconstructing its history from old tickets. She wants to know where Anthropic staff access is being recorded, across an internal organization and one that serves the vendor's customers.

The feature is Access Transparency, which records Anthropic personnel access to the data it covers and can't be turned off once on. To find out which organizations and workspaces have it, she should ask the Anthropic account team.

The two organizations may differ. The vendor has Anthropic's approval to offer Enterprise Frontier Safeguards (EFS, in beta) to its customers, so different Access Transparency rules apply, but only in the organization carrying customers' traffic. In the internal organization on Claude Models on Google Cloud (Anthropic managed), it turns on per workspace when EFS is enabled, a customer-managed key is attached, or Anthropic Human Review is turned off.